Getting Claude's answer about a Files API upload works like any other message request in the Anthropic Rust SDK. The user message holding the file block is wrapped in `MessageCreateParams`, here for `claude-opus-5-6`, and sent through the regular Messages API with `client.messages().create(params)`. The reply's text is read with `.text()`.

```rust
let question = MessageParam::user([
    DocumentBlockParam::from_file_id(&file.id).into(),
    ContentBlockParam::text("Summarize this report."),
]);
let params = MessageCreateParams::new("claude-opus-5-6", [question], 16000);
println!("{}", client.messages().create(params).await?.text());
```